A market-research product splits work between two agents: one gathers leads, and the other reads the pages it is handed. Some handed-over links open and others do not.

In a multiagent session on Claude Managed Agents (beta), the `web_fetch` tool opens a URL from another agent only if it reached that agent through an accepted source. A link that the gathering agent got as the address of a web search result or in user message text qualifies. One that it found only in `bash` output or an MCP tool result does not.

The result of a directly called custom tool, meaning a tool the application runs, is an accepted source unless it is marked `is_error: true`. That is so even if Claude wrote the text, as with a note-saving tool that repeats its input. Such a tool can add URLs, which is a reason to keep `allowed_domains` set on `web_fetch`.